The header `anthropic-beta: max-tokens-3-5-sonnet-2024-07-15` told the Claude API to allow a longer output from Claude Sonnet 3.5. Anthropic released it on July 15, 2024, and a request that carried it could receive a response of up to 8,192 tokens. It was sent as a request header:

```
anthropic-beta: max-tokens-3-5-sonnet-2024-07-15
```

The feature was in beta at that point. It left beta on August 19, 2024, after which the header was no longer required.